`SendMessage` is how a Claude Code session sends messages to other agent sessions. Version 2.1.222 improved auto mode safety around it: each such message is now evaluated by the permission classifier before dispatch. The evaluation therefore happens ahead of sending, not after the message has gone out to the other session.